Developers who want help from Claude in building a backend that is reactive, type-safe and production-grade can find a plugin for that purpose on the Claude marketplace. It comes from Convex, which presents it as a Convex backend skill. The plugin appears under the name Convex Backend.